Keeping a branch's history safe from an agent takes protection on your Git host, such as GitHub. Listing a branch in `git.allowed_push_refs`, the self-hosted Claude Managed Agents setting that chooses where agents can push, also lets agents force push to it, which can wipe out its history. Since the Git host is the only place where a force push can be stopped, set up protection there for the branches that matter.